# Code review: a new eval case for a Claude Code plugin

The pull request adds a case for `claude plugin eval` (Claude Code v2.1.269 or later). It contains `evals/rename-commit/prompt.md`, shown here, and several files under `evals/results/`.

```markdown
Use the commit-writer skill on @changes.txt
```

**The prompt names the skill.** The body of `prompt.md` should be a request the skill is meant to handle, worded the way a user would type it. Remove "commit-writer".

**`@changes.txt` attaches nothing.** Claude receives the body exactly as written, and `@path` mentions are not expanded into file attachments. When a task requires reading a file, grant a tool for that in `allowed_tools`.

**The file won't be there either.** Every run begins in an empty working directory. Either set up the workspace first or put the material into the prompt. The change here is one sentence long, so inline it.

**Limits belong in frontmatter.** `max_turns`, `timeout_seconds`, `model`, `tags`, and `allowed_tools` are set between `---` lines at the top of `prompt.md`. Suggested rewrite:

```markdown
---
max_turns: 10
allowed_tools: [Read, Glob, Grep, Skill]
---

Write me a commit message for this change: I renamed getUser to fetchUser and updated the three call sites.
```

**Blocking: there is no grader.** A grader is a pass/fail check on the run, and a case that has none fails to load. Add at least one, as a `graders/<name>.md` file or as a `graders:` entry in `case.yaml`.

**Drop the results files.** Each eval run writes into `evals/results/`. Remove them from the commit and list that directory in `.gitignore`.